**Teaching Claude a tool or a procedure in Slack**

A team that wants Claude in Slack to follow a particular process, or to handle a specific tool properly, gives it written instructions for that job. In Claude Tag those instructions are called skills, and one or more of them can be bundled together as a plugin. The channel's Configure page is one place to set them. The others are a skills repository, a bundle, and the **Skills and plugins** tab that sits under **Claude's access**.